**An egress NetworkPolicy for Claude apps gateway pods on EKS**

An egress NetworkPolicy can block the EC2 instance metadata service at `169.254.169.254` for Claude apps gateway pods on Amazon EKS. This works when the gateway uses IRSA (IAM Roles for Service Accounts), as the AWS example does for its Amazon Bedrock credentials. With IRSA, the AWS SDK exchanges a projected service-account token with AWS STS, so the credentials don't depend on instance metadata. A pod on an EKS node without IRSA gets its credentials from instance metadata instead.